A craft brewery keeps one Claude project per product line, and its operations developer wants a small command-line tool that shows which labels a project carries and can change them without opening a browser.

The Claude Admin API covers this with project tags. A tag pairs a tag key, such as a "product line" category, with a value. Two endpoints work on a single project. Get Project Tags reads the tags, and Update Project Tags sets or removes them:

```
GET  https://api.anthropic.com/v1/organizations/apps/projects/{claude_project_id}/tags
POST https://api.anthropic.com/v1/organizations/apps/projects/{claude_project_id}/tags
```

The tool's "show" command maps to the `GET` request and its "change" command maps to the `POST` request, with the project's ID in place of `{claude_project_id}`. The project tag endpoints are in beta, so the requests use the beta header `ce-project-tags-2026-10-09`.